The `/seo-audit` skill in the Marketing plugin of Anthropic's anthropics/knowledge-work-plugins repository has a fallback for keyword research when tools are not connected. It tells Claude to research the keyword landscape with web search and to include this note about SEO (search engine optimization) tools and MCP (Model Context Protocol): "For more precise volume and difficulty data, connect an SEO tool like Ahrefs or Semrush via MCP. The audit will auto-populate with ranking data."